Sensitivity label blocking on the Claude Enterprise plan is off by default. The feature, a best-effort filter that keeps Claude from reading files and email with the Microsoft Purview labels an organization has blocked, has to be turned on by an Owner. The Owner does this under Organization settings > Data and privacy > Blocked sensitivity labels.